**Briefing: Signing in to plugins with a Claude account**

*What was announced.* On December 16, 2026, Anthropic posted an entry in the Claude changelog titled "Sign in to plugins with your Claude account." It introduced a beta feature that lets people sign up for, or sign in to, supported plugins using the Claude account they already have. The stated benefit is that a person can add a plugin without creating a separate login, which leaves one less login to manage.

*Who can use it.* The beta covers five plans: Free, Pro, Max, Ultra, and Team. The feature applies to plugins that support it, so holding an eligible plan is one condition and the plugin's support is another.

*What it does.* Anthropic limited the scope of signing in with Claude to two jobs: creating an account and logging in. The announcement says it is "for account creation and login only."

*What developers do.* A developer can offer Claude as a sign-in option in three kinds of product: a plugin, an app, or a website. The route that Anthropic describes has two parts. The developer creates an app in the Claude Console and then follows the steps in the docs.

*Status.* As of the December 16, 2026 announcement, signing in with Claude was a beta feature.